The owner of a property-management app has an agent with long instructions and several custom tools. He dislikes paying full price for that same opening text on every call and has blocked out a day to build some reuse mechanism. The Claude Agent SDK already does this through automatic prompt caching. After the first call, the system prompt and tool schemas are cached with no configuration. Subsequent calls that share the same prefix pay a reduced input token cost for the cached part.

The condition is an unchanged prefix, so he reuses the same `ClaudeAgentOptions` across runs. He can confirm the effect in Python from the `ResultMessage`, the last event that `receive_response()` yields: its `.usage` includes `cache_creation_input_tokens` for cache writes and `cache_read_input_tokens` for cache reads.